An internal gateway at a ski-resort operator answers on a single host and port for several things: staff login, a payroll dashboard and a status page. The quickest way to fix OAuth sign-in for the resort's lift-maintenance MCP server in Claude Enterprise looks like aiming a new MCP tunnel route at that gateway.

That shortcut opens more than the login endpoints. A route, which maps a name to an internal address, exposes each path on its internal host and port. Those paths become reachable by Claude and by any process that can reach the tunnel's proxy, so the dashboard and status page would be exposed too.

If possible, point the authorization server's route at an address that serves only the OAuth endpoints. For the resort, that means finding or setting up a host and port with nothing else on it, then using that address for the `auth` route.